The `agent` field of a CreateSession request in Claude Managed Agents (beta) says which agent the session runs. A string such as `"agent_abc123"` is shorthand for that agent's latest version, and a `{type: "agent", id, version}` object names one specific version. `environment_id` is required alongside it. Python and TypeScript send the request with `client.beta.sessions.create`.

```json
{
  "agent": "agent_abc123",
  "environment_id": "env_abc123"
}
```